Marisol builds firmware, and her half-finished changes exist only in a folder on her laptop. She wants to direct Claude Code from a browser on the shop-floor computer, and she is unsure which browser-reachable option works on those files.

Claude Code has both cloud sessions and Remote Control sessions, and they differ in where they run. Cloud sessions run on cloud infrastructure. Remote Control sessions run directly on her machine and interact with her local filesystem, while claude.ai/code or the Claude mobile app acts as a window into them.

Because the work depends on files on the laptop, Remote Control is the match. She runs `claude remote-control` in the project directory and uses the URL it displays to connect from the other computer. The cost of this choice is that the laptop has to stay on and the `claude` process has to keep running.